A tutoring platform charges each school's Claude usage to that school. For a school that was never fully set up, the token lookup came back empty, yet the lesson generator raised no error. The developer asks who pays in that case.

Possibly the platform itself. Under Linked billing, part of the Claude Platform OAuth beta, the school's OAuth access token is what bills the school. Given a null token, the Anthropic SDK might fall back to the developer's own credential and bill the developer. When the lookup finds nothing, the code has to stop before it builds the client. In Python, with `customer_access_token` holding the lookup's result:

```python
if not customer_access_token:
    raise RuntimeError("No access token for this customer")

client = anthropic.Anthropic(auth_token=customer_access_token)
```

With this check, a missing token halts the request before any fallback can happen.